**Worked example: a competitor-pricing report with a Managed Agents outcome**

A developer wants Claude Managed Agents to produce one file, a pricing report, using the Python SDK. A single report is a checkable deliverable, so the session begins with `user.define_outcome` in place of `user.message`. With an outcome, the harness scores each iteration against a rubric and the agent reworks its output until the rubric is met.

The rubric is ordinary text. A Markdown list works, with each line stating something a grader can verify:

```python
STARTER_RUBRIC = """# Report rubric - starter, tune the criteria
- Output is a single `report.md` in /mnt/session/outputs/
- Every claim cites a source URL
- Includes a summary table with one row per competitor
- Prices are current as of the run date and each row says where it was read from
- No placeholder text, TODOs, or empty sections remain
"""

client.beta.sessions.events.send(
    session_id=session.id,
    events=[
        {
            "type": "user.define_outcome",
            "description": "Write a competitor-pricing report as report.md",
            "rubric": {"type": "text", "content": STARTER_RUBRIC},
            "max_iterations": 5,
        }
    ],
)
```

The `description` states the job, and the `rubric` object wraps the string with `"type": "text"`.

One criterion demands prices that are current on the run date, which has two consequences for setup. The agent must have `web_search` and `web_fetch` set to `enabled: true`, since it has to read live pages. And if the environment uses `limited` networking, the competitors' sites must appear in `allowed_hosts`, because the web tools reach nothing outside that list and return no results when it is empty. Any host placed there is also opened to the sandbox.